"a condition has no NOT" is one of the refusal messages that Claude Approvals gives for a policy file such as `.claude/approvals.yml`. Claude Approvals is a check on GitHub pull requests that reports who still has to approve. The message means that NOT isn't available in a policy condition, and the fix is to write the opposite operator instead. Make the change wherever the refusal appears, because one refusal makes the whole policy file unusable.